Reviewing a teammate's setup notes for a genealogy research agent, a developer spots that all three generated secrets come from the same hex command, and that the notes say to edit every line by hand. Both points differ from the quickstart for self-hosted Claude Managed Agents on Docker Compose.

There, two values in `.env` are hex and one is base64:

```bash
CMA_PG_PASSWORD=$(openssl rand -hex 32)
CMA_SERVER__API_KEY=$(openssl rand -hex 32)
CMA_STORE__CREDENTIALS_ENCRYPTION_KEY=$(openssl rand -base64 32)
```

The first is the database password, and the second is the server API key that applications send. The third encrypts the server's stored secrets. The shell block that writes `.env` fills in all three, so nobody types them.

A single manual edit remains. The developer opens `.env` in an editor and swaps the placeholder in `ANTHROPIC_API_KEY=sk-ant-...` for a real Claude API key, which the server uses for model calls.